**Why do I see `StringEquals` all over the EFS transcripts policy but `StringNotEquals` in the review policy?**

The two roles gate S3 access by source identity in different ways. In the Amazon S3 Terraform for Claude Platform's Enterprise Frontier Safeguards (EFS), every S3 statement of the transcripts role names one exact `aws:SourceIdentity`: `anthropic-efs-transcripts`, `anthropic-efs-transcripts-removal` or `anthropic-efs-transcripts-check`.

The review role's write, read and `s3:ListBucket` statements instead exclude a single value:

```hcl
StringNotEquals = { "aws:SourceIdentity" = "anthropic-efs-review-removal" }
```

A review session under the removal identity therefore gets none of those grants. Its own version-listing and version-deleting statements use `StringEquals`. All of this is from the review-only copy; customers run only the file from the **Connect storage** dialog box.